**How does the claude-agent-sdk-demos email agent pick up component files, and do I have to restart it after every edit?**

The design handles edits with hot reload. In the UI State and Components Specification for the email agent in `anthropics/claude-agent-sdk-demos`, a TypeScript class named `ComponentManager` is responsible for both jobs. Its `loadAllComponents()` method loads every component template (the `config` that a component file exports) and resolves to a `ComponentTemplate[]`. Its `watchComponents(onChange)` method hot reloads when files change, and the `onChange` callback you supply is handed the list of component templates as a `ComponentTemplate[]`.

```typescript
class ComponentManager {
  loadAllComponents(): Promise<ComponentTemplate[]>;
  watchComponents(onChange: (components: ComponentTemplate[]) => void): void;
  // ...other methods
}
```